A head of operations at a fund administrator is deciding whether junior staff may query the books through Claude. One analyst can view only some records in the firm's finance system, and she wonders if connecting Claude would show him more than that.

The firm uses Ceviche, a finance operations platform for bills, approvals and allocations across funds and entities. Ceviche MCP is what gives Claude read-only access to a team's books there. Each user signs in with their own Ceviche account, and Ceviche's listing in the Claude marketplace states: "Claude sees exactly what you can see in Ceviche, and nothing more."

According to that statement, the analyst's view through Claude matches his view in Ceviche. Records visible to his account are visible to Claude when he signs in, and records outside his view stay outside Claude's.